**The draft sounds like the competitor wrote it**

Sofia heads marketing at a maker of warehouse robots. Her first attempt at a comparison drew only on a rival's brochure, and the result described her own strengths in the rival's vocabulary. A rep also suggested adding a rumor about the rival's discounts.

When building a competitive comparison with Claude Cowork, the choice of sources addresses both concerns. Sofia includes her company's positioning doc, so that the "where we win" rows are written in her company's language and not in the competitor's framing. For the competitor's side, she supplies its public materials: the pricing page and the datasheet. Those are the documents that prospects see themselves, so a deck compared against them stays defensible in front of a customer.

She puts all three files in her working folder and mentions both the competitor's pages and "our positioning doc" in the prompt.